After a long phone call about retirement plans, financial planner Mei-Ling wants to write down what was said while it is fresh. She also wants to reread an earlier entry, fix a mistake in it, and discard a rough draft.

She keeps such records in Nevis, a wealth management platform with an MCP connector that lets her work with Nevis from Claude. The connector's note tools number five:

```
nevis_create_note
nevis_get_note
nevis_list_notes
nevis_update_note
nevis_delete_note
```

Capturing the call matches `nevis_create_note`. Finding and rereading the earlier entry matches `nevis_list_notes` and `nevis_get_note`, the fix matches `nevis_update_note`, and discarding the draft matches `nevis_delete_note`. Mei-Ling needs an active Nevis account and a connected connector, after which she can ask Claude to capture notes within the same conversation.